**We told Claude to triage requests in our intake channel, but some posts get no response at all. I thought it handled everything posted there?**

Check whether those posts tagged Claude. The automatic triage role in Claude Tag, saved to channel memory with "remember for this channel", is worded to act on a tag:

```text
@Claude remember for this channel: when someone tags you on a request, check whether it duplicates something already reported, answer it directly if the answer exists, and otherwise route it to the right owner with a one-line summary.
```

A request that never mentions Claude doesn't meet that "when someone tags you" condition. The fix is to pair the triage role with a weekly rollup routine, a scheduled job in the same channel, so untagged posts are still swept.